**Sending a version, a beta or a workspace ID when listing environments**

A request to the Claude API's beta List Environments endpoint, `GET /v1/environments`, can state an API version, beta names and a workspace ID in its headers, and each of these headers is marked optional. The version, such as `2026-10-21`, is a string sent as `anthropic-version`. Beta names, such as `managed-agents-2026-04-01`, form an array of `AnthropicBeta` sent as `anthropic-beta`. A workspace ID is a string that goes in `anthropic-workspace-id`.

```
"anthropic-version": optional string
"anthropic-beta": optional array of AnthropicBeta
"anthropic-workspace-id": optional string
```